The Sandstone connector for Claude provides three tools, named `execute`, `introspect` and `search`. The connector links Claude to Sandstone, a system for legal departments that holds requests, documents, companies and people tied to legal work. It works through the Sandstone API, which uses GraphQL, and stays within the signed-in user's workspace and permissions.